Converting files from one format to another is a job Claude can help with once it can read and write files. So is documenting code automatically, in a workflow where Claude adds docstrings, comments or README files to a code base. The same file access can be built into an IDE or other development tools. On Claude Platform, all three uses rely on the text editor tool, supplied through the Messages API.